Every document that leaves Fatima Rahimi's firm follows a house style, and as practice support manager she is the one who sends drafts back when they do not. Lately attorneys have been using Claude to analyze discovery, and the drafts vary in tone from one lawyer to the next.

For court filings or client deliverables, there are two ways to steer Claude. The attorney can specify the level of formality needed, or can provide template documents from the firm. Direction matters because Claude's output may otherwise default to more casual formatting.

Fatima circulates a short note. For a client report, attorneys should state in the prompt how formal the document must be. Where the firm already has a template memo, they should give it to Claude along with the discovery documents. Dates, quotes and citations still get verified before anything is filed or sent.